A developer reading the tool list of a clinical vocabulary connector for Claude notices several names that begin with an unfamiliar word, and she wants the full group written down accurately for her team's notes. In the SNOMED CT Terminology connector, four tools carry the `snowstorm_` prefix:

```
snowstorm_get_concept_native
snowstorm_list_codesystems
snowstorm_list_versions
snowstorm_search_concepts
```

The word also appears in the description of how the connector runs: it is a stateless proxy to the configured Snowstorm instance. The connector, built and maintained by SNOMED International, gives Claude direct access to SNOMED CT, a clinical terminology used in electronic health records. These four tools are read-only, as is every other tool in the connector, so none of them modifies terminology data.